**Q: Will Claude Code remove a worktree that still has unsaved work in it?**

Since Claude Code 2.1.327, it asks first. That release changed the `ExitWorktree` tool to ask before removing a worktree that may hold unsaved work. In don't-ask mode, or when nobody is there to answer, the removal is refused. The refusal has three exceptions, and any one of them can allow the removal:

- an allow rule
- auto mode
- bypass permissions mode

An unattended run with none of these keeps a worktree that may hold unsaved work. When an allow rule, auto mode or bypass permissions mode allows it, the removal is not refused.